**Q: No Shopify, no Square, just exports from my supplier's portal. I've heard plain CSVs are fine for the inventory planner. True?**

A: True. CSV input is a fully supported first-class mode of the inventory-planner skill in Anthropic's Small Business plugin, as two files or one. The sales history file has one row per sale or per item-day:

```
sku, date, units_sold
```

The stock file looks like this:

```
sku, name, on_hand, unit_cost, vendor, lead_time_days, on_order
```

Your headers don't need to match. The skill accepts whatever column names came out of your system and maps them. It then reports the mapping back so that you can catch a wrong guess before it becomes a purchase order.